**I assume Chatbase customers had to do a lot of tuning before Claude worked for support. True?**

Anthropic's case study on Chatbase reports the opposite. It says Claude's natural tone and its understanding of context made it effective for customer support without requiring extensive customization. The case study also reports that customers of the Chatbase support platform consistently stuck with Claude once they had implemented it. Both points are claims made in Anthropic's write-up about Chatbase's customers; it gives no retention percentage and does not specify which Claude model version those customers were using.